**Q: Last I checked, the Messages API endpoint on Amazon Bedrock was a research preview and I had to ask an Anthropic account executive for access. Still true?**

No. That was the situation on April 7, 2026, when the endpoint was a research preview in `us-east-1`. On April 16, 2026, Claude in Amazon Bedrock opened to all Amazon Bedrock customers.

At that opening, Claude Opus 4.7 and Claude Haiku 4.5 became available self-serve from the Bedrock console. You call them through the Messages API endpoint at `/anthropic/v1/messages`, which takes the same request shape as the first-party Claude API. Coverage at that date was 27 AWS regions, with both global and regional endpoints.